`trustManager()` is one of three builder methods through which the Anthropic Java SDK accepts custom HTTPS/SSL implementations. Its companions are `sslSocketFactory()` and `hostnameVerifier()`, and they are chained on `AnthropicOkHttpClient.builder()` with objects that the application supplies. Most applications should not call any of them. The system defaults include special optimizations, and modifying the implementations can lose those.

```java
import com.anthropic.client.AnthropicClient;
import com.anthropic.client.okhttp.AnthropicOkHttpClient;

AnthropicClient client = AnthropicOkHttpClient.builder()
    .fromEnv()
    .sslSocketFactory(yourSSLSocketFactory)
    .trustManager(yourTrustManager)
    .hostnameVerifier(yourHostnameVerifier)
    .build();
```